**Consistent terminology as a lookup table**

Consistent terminology, a content guideline for Agent Skills on Claude Platform, asks the author to settle on a single term for each idea and hold to it through the entire Skill. Claude parses and follows instructions more easily when the vocabulary stays fixed.

| Always use | Do not mix in |
|---|---|
| API endpoint | URL, API route, path |
| field | box, element, control |
| extract | pull, get, retrieve |

The fault to avoid is alternating among the words in a row.